Clicking a reference in an analyst's report viewer always opens the page after the right one. Her viewer component stores pages in a list that counts from zero, and she passes it the number from Claude's response unchanged.

Citations for PDF documents in the Claude API include the page numbers where the information was found, and these numbers are 1-indexed: the first page of the file is page 1, not page 0. They arrive in citations of type `page_location`, in the fields `start_page_number` and `end_page_number`. Code that shows the number to a reader can print it directly, while a zero-based viewer needs one subtracted:

```python
if citation.type == "page_location":
    label = f"p. {citation.start_page_number}"
    viewer_index = citation.start_page_number - 1
```

This example uses the Python SDK. The citations feature is supported on all current Claude models, such as `claude-sonnet-5-5`.